**Is the user profile header enough to keep a customer's usage off my bill?**

*We always send `anthropic-user-profile-id`, so I figured that if our API key gets used instead of the Linked billing customer's token, the customer still pays.*

The header alone won't do that. When a request goes out with your API key rather than the customer's OAuth access token, the outcome depends on what it carries:

- **`anthropic-user-profile-id` plus `bill_to: "user_profile"`:** the request fails, or it bills the customer the header names.
- **Only the header, or neither:** Anthropic bills you.

So add `billing_policy` with `bill_to: "user_profile"`, together with the `user-profiles-billing-2026-10-01` beta header, to each request from any process where `ANTHROPIC_API_KEY` might be set beside a customer's token. This applies to Linked billing in the Claude Platform OAuth beta.